Analyzing GPU kernel and PyTorch trace performance, optimizing inference throughput with Hyperloom, serving large language models with vLLM on AMD Instinct GPUs, and sending image and audio through local AI on Ryzen AI are four separate jobs. One plugin in the Claude marketplace lists all four of them: AMD Skills, which collects AMD's verified Agent Skills.